**Q: I moved my Claude streaming call to `client.async()` in Java and expected a `CompletableFuture` like my other async calls. What am I supposed to do with the result?**

Most methods on the asynchronous client of the Anthropic Java SDK do return `CompletableFuture`s, but `createStreaming` returns an `AsyncStreamResponse` (full name `com.anthropic.core.http.AsyncStreamResponse`). You consume it by calling `subscribe()` with code that receives each chunk, a `RawMessageStreamEvent`, as it arrives:

```java
client.async().messages().createStreaming(params).subscribe(chunk -> IO.println(chunk));
```

In this snippet `client` is an `AnthropicClient` and `params` is a `MessageCreateParams`. The type you may know from synchronous code, `StreamResponse` with its `stream()` method, belongs to synchronous clients. `IO.println` is the JDK 25 form; use `System.out.println` on earlier JDKs.